**Installing the `binder-gauntlet` skill**

The `binder-gauntlet` skill, for designing and checking de novo miniprotein binders, is installed in Claude Code from Anthropic's `anthropics/life-sciences` marketplace with two commands:

```
/plugin marketplace add anthropics/life-sciences
/plugin install binder-gauntlet@life-sciences
```

The user then asks "which skills do you have?" and confirms that the list includes `binder-gauntlet`. The last step is to run the skill's self-test once:

```bash
python3 ~/life-sciences/binder-gauntlet/scripts/sequence_profile.py --self-test
```